**I assumed that updating an agent's memory simply overwrites the old text for good. Should I keep my own backups?**

The earlier text is kept for you. A memory store in Claude Managed Agents (public beta) holds small text files called memories, and each time a memory is mutated, the platform writes a memory version: an immutable snapshot with an ID beginning `memver_`. Creating, modifying and deleting all count as mutations.

These snapshots pile up for as long as the parent memory lives. They give you an audit trail of what changed, and they are the basis for rolling back to an earlier point in time. In the Python SDK you reach them through `client.beta.memory_stores.memory_versions`.